**Q: Where do repos and uploaded files end up inside the container for a Claude Managed Agents deployment?**

Each resource type has its own default path in the Claude Managed Agents beta. A `github_repository` resource, defined by a `url` and an optional `checkout`, mounts at `/workspace/<repo-name>`. A `file` resource, defined by the `file_id` of a previously uploaded file, mounts at `/mnt/session/uploads/<file_id>`.

Both types accept an optional `mount_path` that replaces the default:

```json
"resources": [
  { "type": "github_repository", "url": "<repo-url>" },
  { "type": "file", "file_id": "<file_id>", "mount_path": "/workspace/orders.csv" }
]
```

In this example, the repository lands at its default location under `/workspace/`, and the file mounts at the path given in `mount_path`.